A hookify `stop` event rule matches when the agent wants to stop, which makes it a completion check. The writing-hookify-rules skill in Anthropic's hookify plugin names three uses: reminders about required steps, completion checklists and process enforcement. Its example sets `pattern: .*` and carries a checklist covering tests, the build and documentation as the message.

```markdown
---
event: stop
pattern: .*
---

Before stopping, verify:
- [ ] Tests were run
- [ ] Build succeeded
- [ ] Documentation updated
```